**What an empty report means**

No thinking block dropped and no invalid block passed to the model: in that case the Claude API's report on your thinking blocks is an empty array. Otherwise each item gives a `type`, a `path` to the block, and a `reason`, and your code should skip items whose `type` or `reason` is unfamiliar. Responses from models that support thinking include the report next to `usage`, provided the request carried `anthropic-beta: thinking-binding-controls-2026-08-01`. The field is called `input_transformations`.